Monday's log opened with a release note and Tuesday's opened with the deploy outcome, in different sentences. Andrei, who maintains a pet-sitting marketplace, ran a diff on the two files and filed a bug against his own script.

No bug exists. The script is the Python tutorial program for async tools in Claude Managed Agents, a beta (header `managed-agents-2026-04-01`) that lets a client message an agent while a slow custom tool runs. The program prints the messages of its agent, which uses `claude-opus-5-6`, and both the wording and the order of those messages differ from run to run. Two logs shouldn't be expected to match.

A better review asks two questions. Do the messages hold the draft and the deploy outcome, as they usually do? Does the last line show that the turn is over?

```text
Session idle: end_turn
```